The command channel in the Zoom Video SDK lets participants in the same session exchange custom data. The Zoom plugin in Anthropic's knowledge-work-plugins repository lists four use cases for it: application-specific signaling, session transfer or waiting room coordination, real-time collaboration data and custom control messages. The channel is session-scoped, meaning it does not span different sessions.